# Troubleshooting: the local Microsoft 365 connector doesn't appear in Claude Desktop settings

**Applies to:** Claude Desktop on 3P with the local Microsoft 365 connector, the built-in server that runs on each user's device and calls Microsoft Graph directly. It activates only from managed configuration, so users can't add it themselves.

**Symptom:** An administrator deployed the connector's entry in `managedMcpServers`, but the connector is absent from settings.

**Cause:** The app rejected the entry while parsing the configuration. Any one of these problems is enough:

- The `scope` field contains a scope name that the app doesn't recognize.
- `tenantId` or `clientId` is missing.
- The `sensitivityLabels` list isn't valid.
- A `url`, `transport`, or `command` field is mixed into the entry.

**A wider effect to watch for:** An invalid `sensitivityLabels` list can affect more than Microsoft 365. When the entry with that list was the only one in `managedMcpServers`, Claude Desktop also blocks the tools of every plugin's MCP servers, and they stay blocked until you fix the entry.

**Fix:** Open `main.log`, the app's main log, and look for a line that names the dropped entry. The file is in the Claude Desktop logs directory:

| Platform | Directory |
| - | - |
| macOS | `~/Library/Logs/Claude-3p/` |
| Windows | `%LOCALAPPDATA%\Claude-3p\logs\` |
| Linux | `~/.config/Claude-3p/logs/` |

The same directory holds `mcp-server-office365-builtin.log`, but that file records the connector's sign-in and Microsoft Graph errors. Configuration parsing messages go to `main.log`, so start there. Then check the named entry against the four causes above and correct it.